Adding a co-editor to a Zoom event and removing one are handled by a single Zoom Events endpoint, so both use one granular OAuth scope: `zoom_events:write:coeditor`, or its variant `zoom_events:write:coeditor:admin`. Retrieving the list of co-editors uses a separate read scope, `zoom_events:read:list_coeditors`, which has an `:admin` variant as well. The Zoom plugin in anthropics/knowledge-work-plugins records both under Co Editors in its granular scopes reference.